**My colleague says Claude only cites documents that arrive through a tool call, so our nightly pre-fetched content needs a dummy tool. True?**

Not on the Messages API. There are two ways to provide `search_result` blocks there, and Claude cites both automatically once citations are enabled. Placing the blocks at the top level of a user message is the route for content that was pre-fetched or cached, which describes your nightly job, so no dummy tool is needed. Returning the blocks from a custom tool is the route for dynamic RAG (Retrieval-Augmented Generation), where the tool fetches content at runtime and Claude cites it in the response. Either way, include `"citations": {"enabled": true}` on the blocks. Your colleague's rule does hold for Managed Agents, which accepts `search_result` blocks only in tool results.